**The `idle` requirement for agent updates**

The `idle` status, in which the agent waits for input, is required before a Claude Managed Agents (beta) session accepts an agent configuration update. For a session that is `running`, send a `user.interrupt` event with no other events alongside it, then wait until the status becomes `idle`. Take care with async tools: the session can remain `running` while the agent is merely waiting, and an interrupt sent to allow the update ends the work being waited for.